**My TypeScript worker for a self-hosted Claude Managed Agents environment loops forever. How do I stop it when the process gets a termination signal or I press Ctrl+C?**

`EnvironmentWorker`, the SDK's beta helper that polls for work and runs tools on your infrastructure, accepts a `signal` option. Create an `AbortController`, pass its signal to the worker, and abort it on both SIGTERM and SIGINT:

```typescript
const ctrl = new AbortController();
process.once("SIGTERM", () => ctrl.abort());
process.once("SIGINT", () => ctrl.abort());

await new EnvironmentWorker({
  client,
  environmentId,
  environmentKey,
  workdir: "/workspace",
  signal: ctrl.signal
}).run();
```

Here `client` is `new Anthropic({ authToken: environmentKey })`, and `EnvironmentWorker` is imported from `@anthropic-ai/sdk/helpers/beta/environments`. Since `.run()` loops until cancelled, calling `ctrl.abort()` is how you end it.